Keeping a customer's user profile while ending Enterprise Frontier Safeguards (EFS) takes two actions, provided that the platform won't serve the customer with zero data retention (ZDR). The customer's traffic leaves EFS first. Next the eligibility mark comes off the profile. A platform that works through the API uses the mark-removal request documented for ZDR, which is identical for EFS. In the Claude Console, the equivalent is to open the user profile and turn off **EFS eligible**.